**Who gets asked before a file leaves, and keeping it out of Google Drive**

Ingrid administers Claude Desktop on 3P (third-party) at a design agency. She let Claude send files to company servers, and now she wants to know when people are prompted and how to stop staff from saving Claude's files to Google Drive.

The setting involved is `mcpFileUploadsEnabled`, which lets Claude upload a session's files to `http` entries of `managedMcpServers`. Recent versions of the app ask before Claude sends its first file to each server. From then on, tool policy and permission mode decide. Local Code sessions ask about files outside their folders, except in Bypass permissions mode.

For Google Drive, Ingrid blocks the tool pattern `*create_file`, which stops people from saving Claude's files there. She also keeps in mind that any server receiving uploads can keep them.